**Design note: where external connections and credentials go in Claude Managed Agents**

Our Claude Managed Agents integration touches three outside systems: an MCP server, several GitHub repositories, and our own webhook endpoint. This note records where each connection belongs.

*MCP server.* The MCP connector splits its setup across two places. The server is declared on the agent, whereas its credentials are injected from a vault at the session. Our design follows that split, so the agent definition names the server and the credential lives elsewhere.

*Vault.* A vault is the Managed Agents piece that holds credentials. We will create one and add the MCP credential to it. Rotation of credentials is supported, OAuth refresh is covered by the feature, and the vault can be archived once we are finished with it.

*GitHub.* Repositories are connected through the `github_repository` resource. Because multi-repo mounting is available, our several repositories fit the feature as it stands. Token rotation is also part of the GitHub integration, and it goes on our operations checklist beside vault credential rotation.

*Webhooks.* Two tasks are involved here: registering an endpoint, and verifying HMAC signatures. Both are in scope for the first release.

| Connection | Where it is set up |
| --- | --- |
| MCP server | Declared on the agent |
| MCP credentials | Vault, injected at the session |
| Repositories | `github_repository` resource |
| Webhooks | Registered endpoint with HMAC verification |